Can a Mythos or Fable model on Claude Platform work through a problem before it replies? For `claude-mythos-preview`, `claude-mythos-5`, `claude-mythos-5-1`, and `claude-mythos-5-2`, the answer is yes. The same is true of `claude-fable-5`, `claude-fable-5-1`, and `claude-fable-5-2`. All four of these Mythos models and all three of these Fable models are supported models for the feature called thinking.